`CMA_SANDBOX_WORKSPACE_KEEP`, the idle cleanup setting that a rollback sets to `0` in `.env`, is overridden by any value in your terminal. In a Docker Compose redeploy of an old self-hosted Claude Managed Agents release, clear it before stopping the new stack:

```bash
unset CMA_SANDBOX_WORKSPACE_KEEP
```

Next, let idle sandboxes save their memory store files. Wait 1 minute longer than `CMA_SANDBOX_MAX_IDLE` in the new `.env`, which comes to 2 minutes by default.